**What a receiver's access log says about webhook deliveries**

Here is a week of log summaries from a server that receives organization webhooks (beta, Claude API), the events that Anthropic sends about resources such as encryption keys.

```text
Mon  status 204 after 0.2 s
Tue  status 200 after 7 s
Wed  status 503 on every attempt, 30-minute outage
Thu  status 301 to a new path
Fri  no requests
```

Monday's delivery succeeded, because any `2xx` status within 5 seconds is accepted.

Tuesday's `200` came too late and counted as a failed attempt. The handler did its slow work before answering. A sound handler verifies the signature, responds with `2xx` inside the limit, discards any event `id` that it has already seen, and leaves lengthy work until after the response.

On Wednesday the events were probably lost. Retries number only a few and happen within the next few minutes, and Anthropic drops an event once all attempts fail.

Thursday's response is one of three triggers for automatic disabling. Anthropic disables an endpoint that returns a redirect (`3xx`), one whose URL resolves to a non-public IP address, and one whose deliveries keep failing. Friday's silence is consistent with a disabled endpoint.

To recover, remove the redirect and send an update request with `"state": "enabled"`. Whatever Anthropic skipped in the meantime won't be delivered later.

This week contains two of the three moments that call for catching up on missed events: the end of an outage and the re-enabling of the endpoint. The third is the first time you add event types to an endpoint. A regular catch-up, such as once a day, applies in addition.